**Q: I've got a pile of Claude Code conversations going and can never find the one I want. Can I label them somehow and come back by that label?**

Named sessions, added in Claude Code 2.0.64, do this. Use `/rename` to give a session a name. To return to it from inside the REPL, Claude Code's interactive prompt, run `/resume <name>`. From the terminal, run:

```bash
claude --resume <name>
```

Version 2.0.64 also improved the `/resume` screen with grouped forked sessions and keyboard shortcuts for preview (P) and rename (R). Separately, that release added support for the `.claude/rules/` directory, which is documented at https://code.claude.com/docs/en/memory.